**Q: Asana's sales staff kept asking the same product questions in Slack. Couldn't a searchable knowledge base have fixed that without agents?**

Arnab Bose, Asana's Chief Product Officer, said it wasn't a practical solution. Before Asana used AI teammates, its name for its AI agents, sellers and customer success staff posted the same questions repeatedly in a shared Slack channel, and subject-matter experts were @-mentioned each time. Bose's objection to a knowledge base, as reported in Anthropic's September 29, 2026 article on Asana, was that the answers are nuanced and they change. "You kind of need to have some amount of taste-making around what is the current state of the product," he said.